# Worked Example: One Zoom App, a Dashboard and a Meeting Panel

Consider a Zoom App that shows a settings dashboard outside meetings and a panel inside them. It is built from patterns in the partner-built Zoom plugin in Anthropic's knowledge-work-plugins repository.

The app imports `zoomSdk` from `@zoom/appssdk` and calls `config()`. The response carries `runningContext`, the name of the surface where the app is loaded. The code below is a shortened form of the plugin's runtime detection pattern, whose full version also requests `shareApp` and `runRenderingContext` and sends `inImmersive` and `inCamera` to a Layers UI.

```javascript
import zoomSdk from '@zoom/appssdk';

const config = await zoomSdk.config({
  capabilities: [
    'getMeetingContext', 'getUserContext', 'getRunningContext',
    'connect', 'postMessage', 'onConnect', 'onMessage'
  ],
  version: '0.16'
});

switch (config.runningContext) {
  case 'inMeeting':
  case 'inWebinar':
    initMeetingUI();
    break;
  case 'inMainClient':
    initDashboardUI();
    break;
  default:
    initFallbackUI();
}
```

In `inMeeting`, the panel can read `meetingID` and `meetingTopic` from `zoomSdk.getMeetingContext()`. It can also read `screenName` and `role` from `zoomSdk.getUserContext()`, where the role is `'host'`, `'coHost'` or `'attendee'`.

The panel still needs the settings that the user chose on the dashboard, which the main client instance holds in state. Under the pre-meeting setup pattern, both instances call `await zoomSdk.connect()`. The meeting instance waits for the `onConnect` event and then sends `postMessage('getSettings')`. The main client instance responds with the settings, and the meeting instance picks them up in a listener:

```javascript
// Main client instance
await zoomSdk.postMessage({ type: 'settings', data: mySettings });

// Meeting instance
zoomSdk.addEventListener('onMessage', (event) => {
  const { type, data } = JSON.parse(event.payload);
  if (type === 'settings') {
    applySettings(data);
  }
});
```

The listener passes `event.payload` through `JSON.parse` before reading `type` and `data`, and `applySettings(data)` is the step that applies the settings to the meeting.